**Slack IDs that match nothing, and sums that fall short**

Kwame, a data engineer at a fintech startup, breaks Claude's Slack costs out by person. The IDs he gets do not match his claude.ai user table, and the rows add up to less than he expected.

He is reading `claude_tag_user_id` from the legacy Claude Enterprise endpoint `GET /v1/organizations/analytics/user_cost_report` (scope `read:analytics`). The value is a Slack user ID such as `U0123ABCDEF`, not a claude.ai user ID, so it belongs against Slack records. It is populated only when `claude_tag_user_id` is in `group_by[]`. It is null for usage outside Claude Tag (Claude in Slack) and for Claude Tag usage not attributed to a single user, such as `monitoring` and `proactive` usage that Claude initiated. Per-user rows can therefore sum to less than the Claude Tag total. The report also omits cost with no user account. New integrations use `GET /v1/organizations/analytics/cost`.